Some engineering groups trial several AI coding assistants at once, for instance Cursor on one team, Copilot on another and Claude Code on a third. A side-by-side report needs measured numbers for each product. For Claude Code usage authenticated against a Claude Console organization, those numbers can be exported from the Claude Code Analytics API, the Admin API endpoint at `/v1/organizations/usage_report/claude_code` that returns daily aggregated productivity and cost metrics.